# Worked example: one `resources/read` exchange in MCP

A client speaking the Model Context Protocol (MCP), version 2026-07-28, wants the text of `main.rs` from a server. It sends a `ReadResourceRequest`, a JSON-RPC message made of `jsonrpc: "2.0"`, an `id`, the method `"resources/read"` and mandatory `params` of type `ReadResourceRequestParams`.

```json
{"jsonrpc": "2.0", "id": "read-resource-example",
 "method": "resources/read",
 "params": {
   "_meta": {
     "io.modelcontextprotocol/protocolVersion": "2026-07-28",
     "io.modelcontextprotocol/clientInfo": {"name": "ExampleClient", "version": "1.0.0"},
     "io.modelcontextprotocol/clientCapabilities": {}
   },
   "uri": "file:///project/src/main.rs"}}
```

Here `_meta` tells the server which protocol version is in use, who the client is and what capabilities it declares, while `uri` names the target.

On success the server answers with a `ReadResourceResultResponse`. Its `result` is either an `InputRequiredResult` or a `ReadResourceResult`, so the client has to be ready for both. The following response, taken from a second read of the same file under a different `id`, holds a `ReadResourceResult` with caching hints:

```json
{"jsonrpc": "2.0", "id": "read-resource-with-ttl-example",
 "result": {
   "resultType": "complete",
   "contents": [{
     "uri": "file:///project/src/main.rs",
     "mimeType": "text/x-rust",
     "text": "fn main() {\n    println!(\"Hello world!\");\n}"
   }],
   "ttlMs": 60000,
   "cacheScope": "private"}}
```

The file's data arrives in the `contents` array, whose single entry gives the URI, the MIME type and the text. A `ttlMs` of 60000 means the client SHOULD consider the result fresh for 60,000 milliseconds after receiving it. With `cacheScope` set to `"private"`, the response MAY be cached and reused only within the same authorization context, and caches MUST NOT be shared across contexts.